# Managing environments and sessions for Claude Managed Agents in Java

Claude Managed Agents is a beta feature of Claude Platform, and the Anthropic Java SDK exposes it under `client.beta()`. An environment is a configuration object that a session points to through its environment ID, and a session pairs an existing agent with such an environment. Five calls cover routine housekeeping:

```java
import com.anthropic.client.okhttp.AnthropicOkHttpClient;

var client = AnthropicOkHttpClient.fromEnv();

// "environment" and "session" are objects returned by earlier create calls
var environments = client.beta().environments().list();
var env = client.beta().environments().retrieve(environment.id());

client.beta().environments().archive(environment.id());
client.beta().environments().delete(environment.id());

client.beta().sessions().delete(session.id());
```

The first two calls only read. `environments().list()` returns the environments, and `environments().retrieve(...)` takes an ID and returns that one environment.

Archiving and deleting both retire an environment, with different consequences. After `environments().archive(...)`, the environment is read-only, and sessions that already use it carry on. `environments().delete(...)` has a precondition: it works only when no session references the environment. An environment that still has sessions attached can therefore be archived without interrupting them, but it cannot be deleted at that point.

Sessions have their own delete method on a different resource. `client.beta().sessions().delete(session.id())` removes a single session, identified by its ID.

| Call | Effect | Condition |
|---|---|---|
| `environments().list()` | Lists environments | |
| `environments().retrieve(id)` | Fetches one environment | |
| `environments().archive(id)` | Makes it read-only | Existing sessions continue |
| `environments().delete(id)` | Deletes it | No sessions may reference it |
| `sessions().delete(id)` | Deletes a session | |